While filling in the founding document for a Model Context Protocol (MCP) working group, a technical writer named Tomás decides that the standard form would be better with an extra section for every group. He plans to slip that change into the same pull request as his own group's paperwork.

The form is the MCP group charter template, and it has its own route for changes. It was adopted by SEP-2149, where SEP stands for Specification Enhancement Proposal. Changing it takes a Process SEP, and the same holds for the rules in the MCP "Working Groups and Interest Groups" document, which apply to every group.

Tomás therefore has two separate tasks. His group's charter follows the template as it stands today and goes in through a pull request. His idea for altering the template itself needs a Process SEP.